**Worked example: moving a test-fixing subagent into a worktree**

A developer with a Claude Code session open creates `.claude/agents/test-fixer.md`. Configuration goes in YAML between the `---` markers at the top, and the Markdown below the closing marker serves as the subagent's system prompt:

```markdown
---
name: test-fixer
description: Fixes failing tests
model: sonnet
---

You fix failing tests. Run the test suite after each change.
```

She doesn't restart. Claude Code watches `.claude/agents/` and `~/.claude/agents/`, picks the file up within a few seconds, and has it ready for the next delegation. A restart would have been necessary had she started the session with `--disable-slash-commands`, or saved the file under a directory added with `--add-dir` or `/add-dir`.

The main conversation's current directory is inside the session's working directories, so the subagent starts there. It runs `cd packages/api` in one Bash call, and that change doesn't persist to its next Bash call. The same holds for PowerShell calls. Her own conversation's working directory is unaffected by the subagent's `cd`.

Next she wants the subagent to work apart from her checkout, so she adds one frontmatter line:

```yaml
isolation: worktree
```

From the next delegation on, `test-fixer` runs in its own git worktree. Any Bash or PowerShell command whose working directory resolves to her main checkout now fails with an error.